# Troubleshooting a plugin headersHelper command in Claude Code

On Claude Code v2.1.238 or later, a `headersHelper` command supplies HTTP headers for plugin archive downloads. It can be set on a marketplace's `url` source or on a plugin's entry in `marketplace.json`. The checks below cover commands that work in a terminal but misbehave under Claude Code.

**The script isn't found.** Relative paths resolve against the configuration directory (`~/.claude`, or `CLAUDE_CONFIG_DIR`), which is the command's working directory. The user's project folder plays no part. Switch to an absolute path or a command on `PATH`.

**The syntax fails.** Claude Code hands the command to `sh`, and to `cmd.exe` on Windows.

**The command or its output breaks the limits.** The command text may hold at most 500 printable ASCII characters and may not contain four or more spaces in a row. It has to write one JSON object to stdout, mapping header names to string values, and exit 0 within 10 seconds:

```json
{"Authorization": "Bearer eyJhbGciOiJSUzI1NiJ9"}
```

**A secret variable is missing.** Variables with credential-like names, such as `ANTHROPIC_API_KEY` or `MY_REGISTRY_TOKEN`, are removed when the command comes from a `marketplace.json` entry, a project's `.claude/settings.json`, or its `.claude/settings.local.json`. The rule matches the one for an MCP `headersHelper`. Load the secret from a file or credential store. Commands in user settings, a `--settings` file, or managed settings keep these variables.

**A `CLAUDE_CODE_` variable is unset.** Each place gets its own pair. A `url` source's command receives `CLAUDE_CODE_MARKETPLACE_URL` and `CLAUDE_CODE_MARKETPLACE_NAME`, while an entry's command receives `CLAUDE_CODE_PLUGIN_NAME` and `CLAUDE_CODE_PLUGIN_ARCHIVE_URL`. Expect no `CLAUDE_CODE_MARKETPLACE_NAME` on the first fetch after a user adds a marketplace by URL, since the name arrives with that fetch.